A consultant looks after the networks of several small businesses, and each client has its own Palo Alto Networks firewall. She found an AI plugin for this hardware in the Claude marketplace and asks whether anything differs when there is more than one firewall to manage.

Something does. The plugin is PanOS MCP, which controls PA-Series firewalls and Panorama with AI, and its marketplace listing gives a specific direction for her case: "For multi-firewall setups use the CLI mode". CLI stands for command-line interface. The listing points to a GitHub repository for this mode, at github.com/apius-tech/Palo-MCP. Because she works with several firewalls rather than one, the condition applies to her, and her next step is to open the apius-tech/Palo-MCP repository and look there for the CLI mode.